# How to publish an approved catalog of MCP servers in Claude Code

Model Context Protocol (MCP) servers connect Claude Code to outside tools. These steps let people in an organization add servers from an approved list while unlisted ones are blocked.

**1. Choose a managed delivery route.** The allowlist `allowedMcpServers` and the denylist `deniedMcpServers` are accepted in any settings scope. Enforcement calls for a managed settings source: server-managed settings, `managed-settings.json`, an MDM profile, or the registry.

**2. Write the allowlist and lock it.** Allowlist entries from all scopes normally combine, so users could widen the list themselves. Adding `allowManagedMcpServersOnly` to the managed settings file leaves the managed allowlist as the only one in force:

```json
{
  "allowManagedMcpServersOnly": true,
  "allowedMcpServers": [
    { "serverUrl": "https://api.githubcopilot.com/*" },
    { "serverUrl": "https://*.internal.example.com/*" }
  ]
}
```

The lock does nothing outside managed settings sources. It also leaves users free to block servers with `deniedMcpServers` entries in their user settings.

**3. Test with `claude mcp add`.** Try adding a server that the allowlist doesn't cover. The command should fail with:

```
Cannot add MCP server "<name>": not allowed by enterprise policy
```

A server that appears on a denylist produces different text:

```
Cannot add MCP server "<name>": server is explicitly blocked by enterprise policy
```

**4. Announce the change.** Servers that people configured earlier produce no such error. When policy blocks one of them as Claude Code starts, it is simply absent from `/mcp` and from the output of `claude mcp list`, and nothing tells the user that policy caused it. Send affected users the names of the blocked servers as part of the rollout.